# Troubleshooting: Claude ignores an app tool in an MCP App view

**Symptom.** Your MCP App renders in Claude, and its view (one rendered instance of the app's UI) registers app tools, which are tools that let Claude change what is on screen. Claude neither asks for approval nor runs the tool.

**Check the conversation.** App tools are tested on the web, in a conversation with the unified Claude experience, which combines chat and Cowork. An account whose message box lets you pick **Chat** or **Cowork** lacks it. On Team and Enterprise plans, an Owner or Primary Owner controls it with the **Chat and Cowork unified** setting in **Organization settings > Capabilities**.

**One tool is missing.** Inspect its name. A name may use only letters, digits, `.`, `_`, and `-`, may run to 128 characters, and must be unique in the view. Claude doesn't receive a tool that breaks the rule, so `add item`, with a space, never arrives, while `add_item` is valid.

**Every tool is missing.** Three limits affect the whole view:

- The view has more than 64 tools.
- The view's tool definitions together exceed 1 MiB as JSON.
- Any tool lacks `type: "object"` at the root of its `inputSchema`.

Each of these leaves Claude unable to use any of the view's tools. Passing `app.registerTool` a plain object as `inputSchema`, instead of a schema object from a schema library, also hides the view's other tools.

**The request came too early.** When the first view opens in a conversation, Claude receives its tools with your next message, so ask for the change in a second message.

**Nothing applies.** Once the causes of Claude finding no tools in the view are ruled out, your organization may not have access to app tools. The rest of the view still works there, so keep the app functional without them.